**Switching between a personal Claude account and a Team organization**

I kept my personal account when we created our Claude Team. How do I hop between them, and why can't I see my old chats on the Team side?

Click your initials or name in the lower left corner, then select the account you want. Your old chats are missing from the Team side because keeping the personal account makes the Team plan a separate Claude organization, and separate accounts don't share data. Those existing chats and projects remain in your personal account, so switch to it whenever you need them, then use the same menu to return to the Team organization.